Every call from a home-renovation estimator returns 200, so its developer believes the history trimming works. A look at the payloads shows otherwise: a slicing bug leaves the last few summarized messages in place right after the summary.

On the Claude API, on-demand compaction (beta `compact-2026-09-04`) returns a `compaction` block that stands in for the messages sent to be summarized. Removing those messages is the application's job, and leftovers can pass without any error. They still do damage. The same material reaches the model twice, once as summary and once verbatim. On a model with preserved thinking, which checks replayed `thinking` blocks against the earlier conversation, the thinking inside the leftovers and the thinking after them becomes invalid.

The fix is to drop every message the compaction request carried when adopting the block, keeping only what was appended afterward.